**An agent definition with fast mode switched on**

Fast mode for a Claude Managed Agents agent requires a model that has it and a `model` value in object form, the same form used to set an effort level. In an agent definition, where `name` and `model` are the required fields, it looks like this:

```json
{
  "name": "triage-agent",
  "model": {"id": "claude-opus-5-5", "speed": "fast"}
}
```

The key that does the work is `speed`, with the value `"fast"`.